A security reviewer named Halima is going through her company's CI pipelines. For each third-party step she asks one question: does this step check what it is handed, or does it run whatever the workflow gives it?

For the Claude Code Base Action (anthropics/claude-code-base-action), the README answers directly. It describes the action as a thin wrapper that installs Claude Code and runs it with the inputs provided, and says that it does not enforce any trust boundaries on its own. Responsibility sits with the caller, meaning the workflow that uses the action: "The caller is responsible for ensuring the working directory and prompt are trusted." Halima's review therefore has to trace two things in each workflow, where the files in the working directory came from and who can influence the text of the prompt.